At a community radio network, the station engineer and the programming lead both want alerts about the playlist-building agents, and they want each message to link back to their own server. The developer wonders whether the two can get different mail.

With self-hosted Claude Managed Agents, every risk detection email, whether about new high-risk sessions or a paused agent, goes to all addresses in `mail.recipients`. Each recipient can see the other addresses. Links in the emails point to the address in `console.url`, where people open the console on the server:

```yaml
mail:
  host: smtp.example.com
  from: cma-server@example.com
  recipients:
    - engineer@example.com
    - programming@example.com
  username: mailer
console:
  url: https://cma.example.com
```

Both people receive the same messages. If `console.url` isn't set, the alerts carry no link.